**Q: A line showed up in my Claude Code transcript saying a deny rule "stands over" one of my plugins. What is that, and will it appear on every call?**

That line comes from sec-default, the mod built into Claude Code that keeps an organization's permission rules out of reach of the plugins a person installs. When it holds a verdict over your plugin on the `tool.check` event, it tells you once for each name and kind in a session, in both the transcript and the debug log:

```
The deny rule in your settings (<rule>) stands over <plugin>'s answer on this <tool> call (allowModsToOverrideDenyRules)
```

The wording does not tell you how your plugin differed. You get the same line whether its answer was looser or whether it kept the decision under other words or another rule.